**I pulled our Claude API usage grouped by model, hoping to see how much we could move to batch. I can't tell from it at all. What am I missing?**

A per-model grouping cannot show that split, so you have to segment the traffic before sizing anything. Three steps cover it:

1. Group the usage data by `service_tier` to see which traffic already goes through batch processing.
2. Use a finer `time_bucket_width` so that scheduled spikes become visible.
3. Ask whoever owns the application which traffic can wait, since the report alone doesn't settle that.

What you are isolating is standard-tier traffic that no one is waiting on. Half of the spend on that slice is the upper bound on your batch savings.